**`report.html` as the single HTML view of eval cases**

`report.html` is the file produced by the report builder in the Claude API skill's build-eval workflow (`/claude-api build-eval`), which builds evals for Claude-powered apps. The builder escapes, sanitizes and sandboxes the text of each case, which makes it the one HTML surface intended for that content. When the builder is not used, the cases stay in markdown. A custom HTML page written for the occasion is not an accepted third option, since case text from transcripts, tickets and logs is untrusted.